*Question:* I want every click Claude makes to carry a "reason" string for my logs. Can I edit the input definition of `left_click` in `computer_toolset_20260801` to add that field?

*Answer:* No. Computer use on the Claude API is a schema-less tool: Claude's model has the schema built in, so you never send one and you can't alter it. Most tools need an input schema from you, but this one is declared by type alone:

```json
{"type": "computer_toolset_20260801"}
```

What you can adjust is which of the 17 member tools (the individual actions, such as `left_click` or `zoom`) are available, through `configs`:

```json
{"type": "computer_toolset_20260801", "configs": {"zoom": {"enabled": false}}}
```

For structured input of your own design, add a custom tool definition to the same `tools` array, under any name except `computer`.